**Third-party inference configuration in the Claude desktop app**

The third-party inference configuration is where the Claude desktop app reads its routing for an LLM gateway, a proxy that an organization runs between Claude Code and the model provider. An organization can deploy this configuration. When it hasn't, you enter it yourself:

1. Select **Help > Troubleshooting > Enable Developer Mode**. The app restarts and gains a **Developer** menu.
2. Select **Developer > Configure Third-Party Inference**.
3. Enter the gateway base URL, followed by the credential and the remaining fields.